To study prompt caching on Claude Academy, including its rules and a lesson that shows it in action, a learner can turn to the course "Claude with Google Cloud's Vertex AI." Three other capabilities are taught just ahead of it, with one lesson each: extended thinking, image support and citations. The course gathers these four topics under the module heading "Features of Claude."